**A conversation about large `MaxTokens` values in the Anthropic Go SDK**

**Junior developer:** I raised `MaxTokens` on a `client.Messages.New()` call, and it now fails without contacting the Claude API. Why?

**Mentor:** Before a non-streaming Messages request goes out, the Go SDK looks at `MaxTokens` and estimates the possible duration. When that estimate passes 10 minutes, the SDK holds the request back and returns `streaming is required for operations that may take longer than 10 minutes`.

**Junior developer:** My context already has a 30-minute timeout.

**Mentor:** A context timeout has no effect on that check. Two things do. The recommended one is switching to `client.Messages.NewStreaming()`. The other is giving `option.WithRequestTimeout()` directly to the client or the request. Any value other than zero removes the error, so pick one with enough room for the response.

**Junior developer:** The timeout is a smaller edit. Why prefer streaming?

**Mentor:** Some networks close connections that sit idle for a while. A non-streaming request with a large `MaxTokens` can then fail or time out before Anthropic's response reaches you, and a request timeout doesn't remove that risk. For longer-running work, consider the streaming Messages API.

**Junior developer:** Suppose I stay non-streaming and set 20 minutes. Is that enough?

**Mentor:** Not by itself. The default HTTP client gives up after waiting 10 minutes for response headers, even with your timeout in place. Supply your own client through `option.WithHTTPClient()` as well:

```go
client := anthropic.NewClient(
	option.WithRequestTimeout(20*time.Minute),
	option.WithHTTPClient(&http.Client{}),
)
```